Before implementing a call to the Zoom Contact Center API, a developer should look up the exact scopes on Zoom's API Hub page for that particular operation. The reason is that each operation defines its own scopes, and the names are often granular. This advice comes from the notes in the Zoom plugin's Contact Center reference, the file `contact-center.md` in the rest-api skill of the partner-built Claude plugin for Zoom integrations.